**`/status` for checking an Agent Platform setup**

The `/status` command, run inside Claude Code, confirms a configuration for Google Cloud's Agent Platform, formerly Vertex AI. A working setup shows `Google Vertex AI` on the `API provider` line. The `GCP project`, `Default region` and `Model` lines report the project ID, the region and the resolved model. A missing provider line means the environment variables aren't reaching the process. The fix is to export them in the shell that launches `claude`, or to set them in the `env` block of the settings file.